A new staff accountant, Priya, has installed Anthropic's finance plugin from the knowledge-work-plugins repository and needs December's profit and loss statement. She does not know what to type or how to write the date.

The financial-statements skill is called with a slash command that takes two arguments:

```
/financial-statements <period-type> <period>
```

The first argument names the kind of reporting period, such as `monthly`, `quarterly` or `annual`. The second, `period`, is the period to report, and the skill gives three example forms: `2024-12` for a month, `2024-Q4` for a quarter and `2024` for a year. For December 2024, Priya types:

```
/financial-statements monthly 2024-12
```

The fourth quarter would be `/financial-statements quarterly 2024-Q4`. The command does not give financial advice, so a qualified financial professional should review the result before it is used in reporting or filings.